At the end of a quarter, a sales operations analyst needs to sort deals by where their paperwork stands: still open, signed or lapsed. For the open ones, he also wants to know whose turn it is.

Six tools in the Signeasy plugin for Claude deal with signing status:

```
signeasy_list_pending
signeasy_list_signed
signeasy_list_expired
signeasy_pending_for_me
signeasy_pending_for_others
signeasy_get_pending_details
```

The three `list` names match the analyst's three groups of pending, signed and expired. The names `signeasy_pending_for_me` and `signeasy_pending_for_others` divide pending items between the user and other people, and `signeasy_get_pending_details` is named for the details of what is pending. This fits the claim on Signeasy's Claude marketplace listing that users can see which contracts need their action, are waiting on others or have been completed.